Farah, a product manager at a shipping company, has shown her colleagues three slide decks about a proposed agent. They remain unconvinced, and she has no access to real data yet.

Anthropic's article "Don't let infrastructure slow down your agent build" (December 14, 2026) recommends building a prototype on mock data and showing it as quickly as possible. The advice appears for teams still deciding whether a use case is worth it, but Anthropic generally recommends it in all instances.

The article gives two reasons. It says Claude "is very good at working backwards from prototypes," a general claim that it ties to no particular model version. It also says that "a live demo that looks real will persuade your teams more than any architecture diagram." Farah can assemble mock shipment records, build a quick prototype on them, and run it live at her next meeting.